**Q: I use Claude Code a lot and have no idea where my tokens go. Is there anything from Anthropic that turns my session history into something I can browse?**

Yes. The session-report skill in Anthropic's `anthropics/claude-plugins-official` GitHub repository does this. Its instructions live at `plugins/session-report/skills/session-report/SKILL.md`. The skill works from the transcripts in `~/.claude/projects` and generates an explorable HTML report of your Claude Code session usage, covering tokens, cache, subagents, skills and expensive prompts. The result is a self-contained HTML file, and it is saved to the current working directory.